**Q: Will hitting Ctrl+C twice in a dialog quit Claude Code? And can I remap it to be safe?**

Usually it won't quit. In most Claude Code dialogs, a double press of `Ctrl+C` or of `Ctrl+D` closes the dialog and leaves Claude Code running. This holds for most dialogs and not all of them, so read the hint that appears after the first press. It tells you whether the second press will close the dialog or exit.

Remapping isn't possible. `Ctrl+C` and `Ctrl+D` are both reserved keys, which means they can't be rebound in `~/.claude/keybindings.json`.